A DevOps engineer moves a colleague's video app to a fresh headless Linux server. The very first call, the one that starts the library, comes back with the number 7, and nothing else runs.

In the Zoom Video SDK for Linux, `sdk->initialize(initParams)` returns error code 7, named Invalid_Parameter, in three situations listed by the Zoom plugin's troubleshooting guide. First, the domain may be wrong: it must be `"https://zoom.us"`, with the protocol included, because plain `"zoom.us"` causes error 7. Second, PulseAudio may not be running, and headless Linux requires it. Third, the file `~/.config/zoomus.conf` may be missing.

She can work through them in order: confirm the domain string starts with `https://`, confirm PulseAudio is running on the new server, and confirm the configuration file exists in the home directory's `.config` folder.